Eligibility for zero data retention (ZDR) tells you nothing about HIPAA when a Claude conversation continues during a minutes-long tool call. A Messages API request that declares the wait tool or sends a `tool_result` block with `status: "running"` can be ZDR eligible, subject to restrictions for Covered Models and provided no message thread is involved. The same request remains outside HIPAA eligibility, because the feature it relies on, async tools, is listed as not eligible for HIPAA.